**Q: I'm getting "Signature is invalid" from the Zoom Meeting SDK for Web. The signature is a JWT, so I assume the signing algorithm is my choice and can't be the problem?**

The algorithm can be the problem, because it must be HS256. A signature generated with the wrong algorithm is one of four common causes of error 3712 ("Signature is invalid") listed by the Zoom plugin in Anthropic's knowledge-work-plugins repository. The full list:

1. The SDK Secret doesn't match the SDK Key.
2. The signature was generated with the wrong algorithm instead of HS256.
3. There is clock skew, meaning a time difference, between your server and Zoom.
4. The `appKey` field in the signature is missing or incorrect.

If you are already signing with HS256, the other three causes remain to check.